**Q: How should a Python chat loop decide when to summarize with Claude's on-demand compaction beta?**

After each turn, add the response's input and output tokens, since the next request sends the reply too. Compact when the total passes `COMPACT_AT_TOKENS`, set near your real input budget, and another turn is coming. Reuse the same model and system prompt. Here `turn` counts from 1 through the list `QUESTIONS`:

```python
conversation_tokens = response.usage.input_tokens + response.usage.output_tokens
if conversation_tokens > COMPACT_AT_TOKENS and turn < len(QUESTIONS):
    summary = client.beta.messages.create(
        model="claude-opus-5-6",
        max_tokens=16000,
        system=SYSTEM,
        betas=["compact-2026-09-04"],
        messages=history,
        compaction={"type": "summarize"},
    )
    if summary.stop_reason == "compaction":
        history = [{"role": "assistant", "content": summary.content}]
```

Check `stop_reason` first, then replace the history instead of appending to it. If no summary comes back, the loop keeps its history and asks again after the next turn.